A finance analyst at a shipping company has been asked for a chart of what each employee used and what it cost, broken out over time. He started by calling the spend limit endpoints of the Claude Enterprise Admin API, but they return each member's limit and period-to-date spend, which isn't the breakdown he needs.

He has the wrong tool. For per-user and time-bucketed usage and cost reporting, a Claude Enterprise organization uses the Analytics API. The spend limit endpoints are for caps and for requests to raise them.

If his director later wants spend tracked by cost code, the Admin API can set project tags, a beta feature meant for that purpose. The Claude Enterprise Admin API itself is in public beta, for Enterprise plans with usage credits enabled.